**Worked Example: Research Comes Back Thin**

Suppose product counsel is using the `feature-risk-assessment` skill from the product-legal plugin in Anthropic's claude-for-legal repository. The assessment needs a Precedent section, which asks whether another company has done something similar and what happened. The configured legal research tool is CourtListener, and the query returns few results.

The skill's "No silent supplement" rule covers this case, along with a query that returns nothing at all. Claude is told to report what was found and stop, and not to fill the gap from web search or model knowledge without asking. The message it is given to say is:

> "The search returned [N] results from [tool]. Coverage appears thin for [regime / precedent]. Options: (1) broaden the search query, (2) try a different research tool, (3) search the web — results will be tagged `[web search — verify]` and should be checked against the issuing authority before relying, or (4) flag as unverified and stop. Which would you like?"

The question goes to the lawyer because a lawyer decides whether to accept lower-confidence sources.

Say counsel picks option 3. Every citation in the Regulatory landscape and Precedent sections must be tagged with its origin, so the few original results would carry `[CourtListener]` and the web results would carry `[web search — verify]`. Had counsel picked option 2 and switched to Westlaw, the new citations would be marked `[Westlaw]`. Connector-retrieved citations can also be tagged `[regulator site]` or with the MCP tool name. A citation supplied by the feature team is marked `[user provided]`, and one recalled from training data is marked `[model knowledge — verify]`.